**Q: My Rust MCP tool returns `Result<CallToolResult, ErrorData>`, so when the weather API is down I should return `Err(...)`, right?**

The Rust weather server in the Model Context Protocol (MCP) tutorial (revision 2026-07-28, `rmcp` crate) does it differently. A failed request to the upstream weather service is returned as `Ok` wrapping `CallToolResult::error`, and the MCP client receives that as a tool failure. A `let ... else` keeps it short:

```rust
let Ok(forecast_data) = make_nws_request::<ForecastResponse>(&forecast_url).await else {
    return Ok(CallToolResult::error(vec![ContentBlock::text(
        "Unable to fetch detailed forecast.",
    )]));
};
```

Here `make_nws_request` is the server's helper that sends the HTTP request and deserializes the JSON response into the given type. The message goes in a `ContentBlock::text`. The weather server does use `ErrorData`, but for a different case: `ErrorData::internal_error` when serializing structured content fails.